A systems administrator pushes Claude Desktop settings to laptops through device management. A manager asks him whether the address checks made by the app's own browser are tied to individual employees' accounts. A sister company, which manages the app from a web console, gave a different answer, and he wants to know why.

Both answers can be right. In Claude Desktop on third-party (3P), the built-in browser checks public website addresses against Anthropic's site safety list, and Anthropic retains basic logs of these checks. For the built-in browser, the account ID in those logs is empty unless the organization uses the Enterprise Admin Console. The reason is that only a console-managed app sends the check as a signed-in user. His MDM-configured devices therefore leave the account ID blank, while the sister company's console-managed app sends its checks signed in.